**`client.beta.vaults.archive` and `client.beta.vaults.credentials.archive`**

`client.beta.vaults.archive(vault.id)` archives a vault in Claude Managed Agents, where a vault holds credentials for an end user, such as a GitHub token. `client.beta.vaults.credentials.archive(credential.id, vault_id=vault.id)` archives one credential and takes the ID of its vault as `vault_id`. These are separate endpoints, both reached through the `beta` namespace of the Anthropic Python SDK. The vault call does not archive the vault's credentials automatically. In the example, `client` is an `Anthropic()` client, and `vault` and `credential` are existing objects.

```python
client.beta.vaults.credentials.archive(credential.id, vault_id=vault.id)
client.beta.vaults.archive(vault.id)
```